**Servicing an already-claimed work item from Go**

Once a host-side poller has claimed work for a self-hosted Claude Managed Agents (beta) environment and launched a container for that session, the Go program inside has no polling to do. It needs a context that ends on interrupt or SIGTERM, so that an early stop still leads to a memory upload, and a worker rooted at `/workspace`. The Go SDK method that then handles the single item is `HandleItem`, on the value that `environments.NewEnvironmentWorker` returns.

```go
ctx, stop := signal.NotifyContext(ctx, os.Interrupt, syscall.SIGTERM)
defer stop()

worker := environments.NewEnvironmentWorker(client, environments.EnvironmentWorkerOptions{Workdir: "/workspace"})
worker.HandleItem(ctx, environments.HandleItemOptions{})
```